Before lunch, Hana has two pull requests to look at: a three-line typo fix and a rewrite of the billing module. She wants a quick opinion on the first and a much more thorough examination of the second.

Claude Code has a separate command for each need. Version 2.1.202 (July 6, 2026) changed `/review <pr>` back to a fast single-pass review, which suits the typo fix:

```
/review 482
```

For the rewrite, that release pointed users to the multi-agent review, in which several agents take part and the user chooses an effort level:

```
/code-review <level> <pr#>
```

Hana replaces `<level>` with the effort level she wants and `<pr#>` with the number of the pull request. After the 2.1.202 change, `/review` was the single pass, so anyone wanting the multi-agent treatment had to ask for it through `/code-review`.